The operator service account is the only identity that can bill a Linked billing customer whose approval covered just the deprecated `org:billing_attribution` scope. This is the account that your back end authenticates as in Linked billing, a beta feature of Claude Platform OAuth. The code exchange for such a customer does return an `access_token`, yet that value isn't the customer's own access token. Don't use it as one.